ClinicalTrials.gov is described in the Clinical Trials Connector listing on claude.com as "the NIH/NLM registry of FDA-regulated clinical studies conducted worldwide." By that description, it is a registry associated with the NIH and NLM, the studies it records are regulated by the FDA, and those studies take place around the world. The Clinical Trials Connector is the marketplace item that gives Claude access to this registry.